Crossword setters use a clue-suggestion agent that runs on Claude Managed Agents (beta), Anthropic's hosted agent loop. Its developer wants to move it to Claude Opus 5.6 and is searching the application code for every place where a model name might be hiding.

The place to change is the agent definition, the configuration that the server stores and versions. Update its `model` field (`Model` in C# and Go). In this Python example, `agent` is the agent as retrieved:

```python
updated_agent = client.beta.agents.update(
    agent.id,
    version=agent.version,
    model={"id": "claude-opus-5-6", "effort": "medium"},
)
print(updated_agent.model)
```

The next session created picks up the new model, except in certain cases that keep the old one. The update replaces the whole `model` value, so any setting worth keeping goes in the same object. An agent managed with `ant apply` gets the object in its file, because an update made any other way makes the next `ant apply` refuse to run.